The back end of a web app is where calls to the Claude API belong. In the typical arrangement, the web front end calls the back end, and the back end holds the credential and makes the Claude API request. Code running in users' browsers shouldn't make the call, since a credential placed in a page's code can be read by anyone who uses that page.